Expense ratios, asset class, start date and portfolio characteristics are among the details on Vanguard model portfolios that can be pulled into Claude. The stated starting point is a need to solve for a target portfolio; given that need, the data is returned by a connector, a link between Claude and Vanguard's data. That connector appears in the Claude marketplace as Vanguard Advisor Tools.